**Q: We're bumping our main model from Claude Sonnet 5 to Claude Sonnet 5.6 and leaving the advisor tool config untouched. Any risk?**

That depends on which model the config names as the advisor. The advisor tool is in beta, and Claude Sonnet 5.6 works with a shorter list of advisors:

- **Mythos:** Claude Mythos 5.2, Claude Mythos 5.1, Claude Mythos 5
- **Fable:** Claude Fable 5.2, Claude Fable 5.1, Claude Fable 5
- **Opus:** Claude Opus 5.6, Claude Opus 5.5, Claude Opus 5
- **Sonnet:** only Claude Sonnet 5.6 itself

If your advisor appears above, you can leave it. Anything else, Claude Sonnet 5.5 and Claude Opus 4.8 included, makes the request fail with a 400 error, so replace it with one of these ten models.